A platform's requests under Enterprise Frontier Safeguards (EFS, in beta) on Claude Models on Google Cloud (Google managed) depend on storage and enrollment both being ready. For a request to a `us` endpoint, for example, the bucket saved for `us` should have the status `active`, and EFS should be turned on for the project making the call. Those are the two conditions to inspect after a failure with the error `storage_bucket_required`.